# Where the Litigation Counsel Plugin Keeps Its Files

The Litigation Counsel Plugin (`litigation-legal`), part of Anthropic's claude-for-legal repository, supports in-house counsel who manage a portfolio of matters. Its data sits in one profile file and four folders.

`CLAUDE.md` is the house practice profile, which records risk, landscape and style. Under `matters/`, the file `_log.yaml` serves as the portfolio ledger and carries one entry per matter. Every matter also gets a folder, `matters/[matter-slug]/`, containing `matter.md` for intake, theory and posture, `history.md` as an append-only event log, `chronology.md` as an advocacy-facing timeline built on demand, and hold notices named `legal-hold-v[N].docx`.

The other three folders hold material that is handled differently. Outbound demands go in `demand-letters/[slug]/`, with `intake.md`, `draft-v1.docx` and `checklist.md`. Incoming demands, subpoenas and regulator letters go in `inbound/[slug]/`, which stores `incoming.[ext]`, `triage.md` and, if there is a response, `response-v1.docx`. Weekly status-request drafts for outside counsel (OC) go in `oc-status/[YYYY-MM-DD]/`, where `_summary.md` sits beside one `[slug].md` email per matter.

The separation follows the workflows. Matters are tracked in the portfolio. A demand letter or an inbound item may or may not rise to a matter. OC status drafts are periodic artifacts. When items in different folders relate to each other, the `related_matters` field and cross-links in `matter.md` connect them.

File formats were chosen by use. The log is YAML because the rollup skills can parse it, and per-matter files are markdown because those are the files counsel reads and edits. Both kinds are kept in the folder as plain text, with nothing proprietary.